**What a satellite operator takes on by building its own sandbox**

Engineers at a small satellite operator want Claude to write scripts that query telemetry tools for many spacecraft at once. A rogue script near those systems would be a serious problem, and their requirements rule out a hosted environment.

Self-managed sandboxed execution suits this case. It implements programmatic tool calling, where Claude calls tools from code, in a restricted container that the team runs itself. The team gets safe programmatic tool calling on its own infrastructure and full control over the execution environment. In return, the system is complex to build and maintain, and the engineers must manage both the infrastructure and the inter-process communication that carries tool calls.

Choose this approach when security is critical and Anthropic's managed solution doesn't fit the requirements. Otherwise, Anthropic-managed programmatic tool calling offers sandboxed execution with no infrastructure to run.